The home dashboard is Canopy's landing page when no project is selected, according to the build plan for this JIRA-like app in Anthropic's archived riv2025-long-horizon-coding-agent-demo repository. It shows recent projects, issues assigned to the user across all projects, a recent activity feed and quick stats, and a prominent "Create Project" call to action appears if no projects exist. The header's project selector has a search input for filtering, lists recently viewed projects first, and is navigable with the arrow keys and Enter.